**How to detect an MCP server's era over stdio**

These steps are for a dual-era Model Context Protocol (MCP) client: one that supports modern versions (`2026-07-28` and later, with per-request `_meta`) and legacy versions (`2025-11-25` and earlier, with an `initialize` handshake). The server may be modern, legacy or dual-era, and the client does not know which.

1. Send `server/discover` as a probe. Servers on revision `2026-07-28` MUST implement this method.

2. Treat a `DiscoverResult` or an `UnsupportedProtocolVersionError` as proof that the server speaks the modern protocol. The error looks like this:

```json
{
  "jsonrpc": "2.0",
  "id": 1,
  "error": {
    "code": -32022,
    "message": "Unsupported protocol version",
    "data": {
      "supported": ["2026-07-28", "2025-11-25"],
      "requested": "1900-01-01"
    }
  }
}
```

3. With a modern server, stay modern. After the error above, retry with a supported version instead of falling back.

4. With a dual-era server, the probe returns the same two possible replies. Stay modern as long as client and server have a modern version in common.

5. If the probe returns an error that is not a recognized modern error, or it times out, the server is legacy. Fall back to `initialize`, and the connection works.

6. Cache the outcome. Clients SHOULD keep the era for the lifetime of the server process.

A modern-only client has no step 5, because it cannot work with a legacy server. The probe is still useful to it. On stdio such a client SHOULD send `server/discover` before anything else, so that a legacy server causes a deterministic failure, and it then shows the user an error that they can act on.